Before adding `clear_at: "next_user_message"` to a system entry in `messages`, a developer has to opt in to a beta. That field makes the entry a turn-scoped system message, one that the Claude API hides from the model after a newer user message arrives. A typical use is a per-turn reminder that asks Claude Fable 5.1 to batch its tool calls. Requests that contain such messages must carry the beta header named `mid-conversation-system-clear-at-2026-08-21`.